**Q: My team already works in Lucidchart and Lucidspark. Is there anything that lets Claude make diagrams we can keep editing there afterward?**

Yes. Lucid is a plugin listed in the Claude marketplace at claude.com/marketplace/plugins/lucid, and it can be added to Claude from that listing. According to the listing, the plugin creates diagrams, flowcharts, process maps and whiteboards that your team can edit in Lucidchart and Lucidspark. It comes with skills for particular kinds of work, such as `lucid-create-flowchart` for flowcharts and process maps and `lucid-diagram-bpmn` for BPMN 2.0 diagrams.